Curative, the employer health insurer that built the provider-contracting agent Gwen on Claude, advises teams to start an agent with one general tool. CEO Fred Turner said the team first planned a set of separate tools, and that this didn't work well because redlining (marking up contract changes) is quite complex. His account of what worked: "What we found works best is that the model just has one tool, which is run Python, and it does all the redlining with a docx library." Gwen runs mostly on Claude Opus.